**`sampling_loop`: arguments, request, return value?**

In Anthropic's simplified Python agent loop for Claude computer use, the function takes a model ID, the conversation so far, and an iteration cap that defaults to 10. Every iteration makes one Messages API request with `max_tokens=4096` and a `TOOLS` array that declares only the computer use toolset.

```python
def sampling_loop(model: str, messages: list[MessageParam], max_iterations: int = 10):
    for _ in range(max_iterations):
        response = client.messages.create(
            model=model,
            max_tokens=4096,
            messages=messages,
            tools=TOOLS,
        )
        messages.append({"role": "assistant", "content": response.content})
        tool_results = process_tool_calls(response)
        if not tool_results:
            return messages
        messages.append({"role": "user", "content": tool_results})
    return messages
```

Here `client` is `anthropic.Anthropic()`, and `process_tool_calls` is the helper that runs the requested actions. Notice the two `return messages` statements. The function hands back the `messages` history when Claude stops requesting tools, and it hands back that same history when the iterations run out.